**Q: Which reasoning-related settings changed between Claude Sonnet 5.5 and its successor? Short version, please.**

Two of them changed when Claude Sonnet 5.6 (`claude-sonnet-5-6`) was released on December 21, 2026.

First, thinking is always on in Claude Sonnet 5.6. Code written for Claude Sonnet 5.5 that turns thinking off can break on the newer model.

Second, the default effort level is different. Claude Sonnet 5.5 defaults to `high`, while Claude Sonnet 5.6 defaults to `medium`. A request that never sets effort therefore runs at `medium` after the switch. If your application depends on the old `high` default, Anthropic's advice at launch was to test several effort levels on Claude Sonnet 5.6 and then set one explicitly.